**Retiring a session while keeping its record**

A team that has finished with a Claude Managed Agents session but may want to look at it later needs the operation that keeps the session around as read-only, which is Archive. If the event history, container and checkpoints should disappear together with the session itself, the operation is Delete. The choice deserves care in both cases, since archiving is not reversible and deletion is permanent.